**If I exclude web fetch results from the response, does Claude end up working with less information or a smaller token count?**

Token usage stays the same. When a completed code execution call consumes a fetch result, Claude reads the code's output, not the raw fetch blocks. The setting only changes what the Messages API sends back to you:

```json
{
  "type": "web_fetch_20260318",
  "name": "web_fetch",
  "response_inclusion": "excluded"
}
```

With `"excluded"`, each nested pair of a `server_tool_use` block and its result block that a completed code execution call consumed is removed from the response entirely. It suits agentic workflows that have no use for raw page content. Direct fetches and paused code execution calls still return in full. The parameter requires `web_fetch_20260318` or later.